The Claude Platform web fetch tool can fetch only URLs that have previously appeared in the conversation. Three origins count: user messages, client-side tool results, and results of earlier web search or web fetch calls. A URL that appears only in Claude's own output cannot be fetched. The restriction exists to minimize the risk of data exfiltration.